Some applications care about a feature more than a model name: any Claude model will do, provided that it supports adaptive thinking. Such an application can decide while it runs, by fetching all models and discarding those that lack the feature. The tool for this is the list call of the Claude Models API, shown here in the Anthropic Python SDK (`client` is a client instance, and `capabilities` is tested first because it can be `None`).

```python
candidates = [
    m.id for m in client.models.list()
    if m.capabilities and m.capabilities.thinking.types.adaptive.supported
]
```